**Q: We create new Slack channels constantly with consistent names. Must I set up Claude Tag by hand for each one?**

Channel name rules can do much of that work. In the Claude Tag admin settings at `claude.ai/admin-settings/claude-tag`, these rules are channel-name patterns with three uses. A pattern can keep Claude out of matching channels, join Claude automatically to new public channels that match, or attach a bundle to every matching channel.

A bundle is the set of connectors, domains, repositories, plugins, and instructions Claude uses where the bundle applies. Automatic joining covers new public channels. Most controls on this admin page need the Owner role or, on the Enterprise plan, the Claude Tag Admin permission.